Model IDs and versioning is a Claude Platform documentation page, found at https://platform.claude.com/docs/en/about-claude/models/model-ids-and-versions. Its subject is how three things work: model IDs, aliases and pinned snapshots. Claude Haiku 4.5 illustrates the last two. On the Claude API, `claude-haiku-4-5-20251001` is a pinned snapshot, and `claude-haiku-4-5` is an alias, meaning a convenience name that resolves to that snapshot.